Porting a refusal handler from direct Claude streaming to an agent session takes more than a copy. The old handler compared `stop_reason` with `"refusal"` and took `stop_details` from `message_delta`, which is how the Messages API signals that a safety classifier stopped a response. The new handler watches for `session.status_idle` and accepts `"refusal"` from either `stop_details.type` or `stop_reason.type`. That second pattern belongs to Claude Managed Agents, where streaming refusals are in beta on Claude Platform on AWS and the Claude API.